# The `No such tool available` error in Claude Code

Tool errors in Claude Code come from the tool calls Claude makes during a session. Claude corrects most of them without the user changing anything, and `No such tool available` shows how that works.

Each session has a tool list. When Claude calls a name that isn't on that list, Claude Code hands the error back to Claude as the result of the call, and the turn keeps going. A tool name that Claude Code has cut to 200 characters fails in the same way. Where Claude Code can work out why the tool is missing, it appends a sentence that explains the cause or names the right tool:

```text
Error: No such tool available: <tool name>
Error: No such tool available: read. Tool names are case-sensitive: call Read instead.
```

In the second line, the appended sentence points Claude from `read` to `Read`. One occurrence calls for nothing from you, since Claude reads the message and the turn continues.

Tools from MCP (Model Context Protocol) servers add a timing case. Just after a session is resumed, a server may still be making its first connection attempt when Claude calls one of its tools. Claude Code waits for that server and reports the error only when the tool is still unavailable at the end of the wait. Versions before v2.1.284 failed the call immediately.

Repetition is the signal to step in. When calls to one MCP server's tools fail this way again and again, look at the server's status with `/mcp` inside the session or with `claude mcp list` in a shell. A server that has failed can be reconnected from `/mcp`.